Building an interview guide with a separate question set per stage requires knowing the stages first. Claude therefore puts four questions to the user: the number of rounds, the interviewer for each (recruiter, hiring manager, peer, skip-level, panel), what each should assess (culture fit, technical depth, cross-functional collaboration), and whether a take-home exercise or work sample appears at any point. This dependency is why the role intake of job-post-builder, a skill in Anthropic's Small Business plugin, marks the interview process as critical.